**Turning off Claude's memory for just one chat**

*I want to try a throwaway idea inside my project without it ending up in what Claude remembers. Can I do that for one conversation only?*

Yes, memory can be switched off per chat, whether the chat is inside or outside a project. Open the "+" menu and turn off "Memory" before you send your first message. The timing matters, so set it while the chat is still empty. A project chat started this way doesn't add to the project's memory, and it doesn't use that memory either, so Claude won't draw on what the project has remembered during that conversation.